**The same test, two different scores**

Mei ran her recipe-tagging agent through its test set on Monday, and every case passed. On Tuesday she ran it again with nothing changed; one case failed and the average cost had moved. She has started hunting for a bug.

There may be none. Outputs from Claude models on the Claude API are nondeterministic, which means an identical agent configuration can produce a different pass rate and a different cost per task from one run to the next. A single run is one sample, and it is too little to decide whether a configuration is cheaper or worse.

For a cost optimization audit, the Claude Cookbook guide "Cost Optimization on the Claude API" (August 9, 2026) advises running many parallel trials. Mei should repeat the eval many times for each configuration, then compare the resulting distributions of pass rate and cost per task before choosing one.